**Printing Claude's reply as it streams, in C#**

In the C# Model Context Protocol (MCP) example client, Claude's answer appears on the console piece by piece. For every line the user enters, the client passes that text and its `ChatOptions` (which contain the MCP server's tools) to a Microsoft.Extensions.AI chat client named `anthropicClient`. It iterates over the results with `await foreach` and prints each one using `Console.Write`. The method being iterated is `GetStreamingResponseAsync`.

```csharp
// query: user input; options: ChatOptions with the server's tools
await foreach (var message in anthropicClient.GetStreamingResponseAsync(query, options)) { Console.Write(message); }
```